After handing an extra upload to a Claude Managed Agents (beta) session that already exists, you can confirm the result by printing each attached resource's ID and type. In Python:

```python
client.beta.sessions.resources.add(session.id, type="file", file_id=file.id)

for entry in client.beta.sessions.resources.list(session.id).data:
    print(entry.id, entry.type)
```

The file must be uploaded beforehand, as `file.id` comes from the Files API. The entries arrive in `.data`, and the endpoint behind the listing is `GET /v1/sessions/{session_id}/resources`.